A fintech team copies the configuration of its Bedrock-backed test server to a new invoice-matching deployment that uses a different provider. The new server refuses to come up, and the developer wants a checklist of likely causes.

A self-hosted Claude Managed Agents server doesn't start in these cases:

- The settings file has an unknown key. The error says where that key is.
- A setting labeled "environment only" appears in the file.
- A setting tied to one provider, store or secret manager, such as one labeled `bedrock` only, is set while a different one is in use.

The third case fits here, so he removes the leftover `bedrock`-only settings. While tidying up, he notes the opposite label as well: a "file only" setting has no environment variable, so it can be set only in the settings file.